Aisha runs a small catering business and has been using Claude without paying. A client thanked her for a wedding job by sending paid Claude access, and she has three event proposals due tonight. She wonders whether the better plan starts now or after some waiting period.

For someone on the free tier, redeeming a Claude gift subscription upgrades the account to the gifted plan immediately, and she keeps full access for as long as the gift lasts. The same holds for a brand-new user who creates a Claude account while redeeming. Aisha opens the gift email on the web, clicks "Redeem your gift," signs in to her existing account, and confirms. She can then write her proposals on the gifted plan that same evening.